A market researcher named Kenji notices that files from his new Claude Desktop projects are turning up in his Documents folder, and from there in his personal OneDrive. He asks his administrator why.

The cause is in the company's configuration for Claude Desktop on third-party (3P). Its `allowedWorkspaceFolders` list has only `~/Documents/Claude`. With that list, Claude Desktop 20.24353.0 or later keeps project files in the Documents folder, which a personal iCloud or OneDrive account can sync. The administrator should add `~/Claude/Projects`, the default location for project files:

```json
[{"path":"~/Documents/Claude"},{"path":"~/Claude/Projects"}]
```

Two exceptions remain after the change. Projects that already have files in Documents keep using that folder, so Kenji's existing projects stay where they are. New projects also go to Documents if his **Storage folder** is `~/Documents/Claude`.